**The "Choose what Claude does on these repositories" dialog**

**Choose what Claude does on these repositories** is the dialog in which an admin finishes setting up Claude Code's Code Review in Organization settings > Claude Ship on claude.ai. The admin leaves the **Code review** checkbox selected and clicks **Turn on**. The dialog's **Steward** checkbox corresponds to PR Steward. If that checkbox is selected and can be changed, the admin should clear it before clicking **Turn on**, unless PR Steward is also wanted on those repositories.